An onboarding assistant inside a project management web app walks new users through dozens of questions. Its TypeScript backend uploads the entire exchange every time, and the developer wants requests to stay small as the chat lengthens.

Message threads, a beta feature of the Claude Messages API, suit long chats: the server keeps the conversation for a short time, so later requests send only new messages. The TypeScript SDK (`@anthropic-ai/sdk` 1.2.0 or later) has a helper, shown here with Claude Opus 5.6:

```typescript
import Anthropic from "@anthropic-ai/sdk";

const client = new Anthropic();

const thread = client.beta.messages.thread({
  model: "claude-opus-5-6",
  max_tokens: 16000,
  system: "You guide new users through setup.",
});

await thread.send({ role: "user", content: "How do I start?" });
const reply = await thread.send({ role: "user", content: "And invite my team?" });
```

The helper is created without `await`; each turn goes out through `await thread.send(...)`.